**Interview question with a model answer: when is grading the wrong tool?**

*Prompt for the candidate.* In Claude Managed Agents (beta), a session can start from a `user.message` or from a `user.define_outcome` event, which attaches a rubric and a grading loop. A client runs a chemistry homework solver and says that accuracy is critical. Would you give each answer an outcome?

*Strong answer.* No. An outcome is for a session whose job is one deliverable: an artifact, a report, a PR or a dataset. A solver answers a stream of questions, which puts it with Q&A agents, support agents and conversational sessions. These run on plain `user.message`. The importance of accuracy does not change that, and it does not justify substitutes such as checker agents or a client loop that re-checks each answer.

*Probe: what does an outcome provide where it does fit?* A separate grader, working in its own context window, scores every iteration against the rubric and tells the agent what is missing on each criterion. The working agent is not the judge of its own output.

*Probe: requests also arrive in a stream for a coding agent that opens a PR per issue. Same answer?* No. Each of those requests becomes its own deliverable, so its session gets an outcome. A reply or short answer never counts as one.

*Probe: a scheduled run closes stale tickets. Another compiles a dataset and emails it.* The first changes records in an outside system, so it starts with `user.message`. The second produces an artifact and keeps an outcome despite the email. If one run did both, the artifact would decide.